**Q: Seems logical to send the task first and then start listening for output. Any reason not to do it in that order with Claude Managed Agents?**

Yes, reverse the order. The event stream of a Claude Managed Agents session is a server-sent event (SSE) connection, and sending before it is open risks losing events that fire in the race window between the two calls. In the Python SDK (beta namespace), the `with` block opens the connection, and anything sent inside that block is guaranteed to be observable:

```python
with client.beta.sessions.events.stream(session.id) as stream:
    client.beta.sessions.events.send(
        session_id=session.id,
        events=[
            {
                "type": "user.message",
                "content": [{"type": "text", "text": "Make the failing tests pass."}],
            }
        ],
    )
    for ev in stream:
        print(ev.type)
        if ev.type == "session.status_terminated":
            break
        if (ev.type == "session.status_idle" and ev.stop_reason
                and ev.stop_reason.type == "end_turn"):
            break
```

Here `client` is `Anthropic()` and `session` is an existing session.